`reason_code`, `accessor_department`, and `accessed_at` give the why, the team, and the time on an `anthropic_access` event, the Access Transparency record in the Compliance API Activity Feed. The individual Anthropic employee is never disclosed, and `actor` always has the same value. An excerpt of an event:

```json
{
  "type": "anthropic_access",
  "accessed_at": "2026-06-08T17:12:06.478035Z",
  "actor": { "type": "anthropic_actor", "email_address": null },
  "accessor_department": "Safeguards",
  "reason_code": "safety_review"
}
```